Translators at a subtitle-production house keep rewording Claude's instructions in their Slack channels, swapping the model, and sometimes switching Claude off altogether. The developer who sets these values by script wants all three habits stopped at the point of the click.

Claude Tag read-only mode covers each one. With this organization setting on, claude.ai and Slack refuse a person's attempt to turn Claude on or off, and they refuse changes to other setting values, such as instructions and the model. The Claude Tag read-only mode rules list exceptions, so he should read them before promising a complete lock.

His script is unaffected, because every Claude Tag API endpoint responds identically in either state. An organization owner activates the mode through **API / Terraform read-only mode** on the **Advanced** tab of Claude Tag's **Slack** page. The Claude Tag API is a beta that only Claude Enterprise organizations can use.